# Worked example: trying an embedded editor before a connector is listed

A developer has a working MCP App on a remote MCP server and wants its view, the rendered UI in Claude, to show `https://editor.example.com` in an `<iframe>`. The connector has no Connectors Directory listing yet, so she tests it as a custom connector, one that is added to Claude by URL. Embedded sites for custom connectors are available only to a limited set of organizations, and not in every conversation.

1. She declares `https://editor.example.com` in `_meta.ui.csp.frameDomains` on the view's `ui://` resource.
2. She computes the sandbox host, which serves the view, for her test address, because the host derives from the server URL. The editor's `frame-ancestors` directive gets that host and `https://claude.ai`.
3. She adds the server to Claude as a custom connector.
4. In Claude on the web, she needs a conversation with the unified Claude experience, which combines chat and Cowork. Her message box offers a choice of **Chat** or **Cowork**, which means her account lacks it. Her company is on a Team plan, so she asks an Owner about the **Chat and Cowork unified** setting in **Organization settings > Capabilities**. On Team and Enterprise plans, an Owner or Primary Owner controls it.
5. Once she has the unified experience, she asks Claude to open the view and names her connector.
6. No approval request for the tool lists the origins, so she opens the review from the line beside the view and allows the origin there.
7. She checks that the editor renders.

An allowed origin appears in `app.getHostCapabilities()?.sandbox?.csp?.frameDomains`. A view opened before approval receives an empty list.